**Our identity provider drops groups on token refresh, but its userinfo endpoint returns them. Can the Claude apps gateway get them from there?**

Yes. Set `oidc.userinfo_fallback` to `true` in `gateway.yaml`, and the gateway fills in a developer's groups from the userinfo endpoint:

```yaml
oidc:
  userinfo_fallback: true
```

Add that line to your existing `oidc` section. Two conditions apply: the userinfo endpoint must return the groups claim, and `oidc.google_groups` must not be set. The setting matters because the gateway rereads groups at each token refresh, and a refresh that omits them leaves the developer with none. That ends the session when `oidc.allowed_groups` is set, and otherwise cuts off upstreams restricted by a `groups` list.